Which failures can trip the circuit breaker and halt enforcement in Claude Enterprise Inference hooks? First check the mode, because in shadow mode (denies block nothing) none can. Outside it, the ones that count are a late verdict from your AI security server, a non-200 status, an invalid or oversized body, and a disallowed host in the URL. **Recent errors** names these `DlpWebhookTimeoutError`, `DlpWebhookStatusError`, `DlpWebhookResponseError` and `DlpWebhookDisallowedAddressError`. Entries reading `DlpWebhookRelayError`, `DlpWebhookTransportError` or `DlpWebhookBlockedError` leave the breaker alone.